An engineer at a hotel group is giving Claude Enterprise members access to a room-inventory MCP server through an MCP tunnel. After setup finishes, he notices that he pasted the wrong domain, and setup has stored it. His first idea is to abandon the tunnel and create a new one.

He can correct the value instead. When setup for a Claude Enterprise MCP tunnel stores a wrong domain or a wrong ID, the stored value can be corrected. The steps are in Anthropic's "Wrong domain or ID" guide, at https://platform.claude.com/docs/en/agents-and-tools/mcp-tunnels/claude-enterprise/correct-a-domain-or-id.

Starting over would carry costs. An organization can have 10 tunnels that aren't archived. Each connect token, which lets a tunnel client connect and receive requests, works for one tunnel only, so an Owner or Primary Owner would have to create a new one in claude.ai.